A customer-support bot shortens old messages before resending a conversation to Claude Fable 5.1. On Amazon Bedrock, the company's long-standing account accepts these requests, while an account that first used Claude in September 2026 returns a 400.

The behavior is preserved thinking: on Claude Fable 5.1 (`claude-fable-5-1`), editing earlier turns invalidates thinking blocks, the model's saved reasoning, and edited history might or might not get a 400. On Bedrock and Vertex, the 400 applies to accounts and projects that first used Claude there on or after August 31, 2026. Earlier ones might or might not get it, so success on the old account is no guarantee. Enforcement scope is decided per model.

Opt-in controls for preserved thinking exist as a beta on the Claude API, Claude Platform on AWS, Bedrock and Vertex. Foundry support is unconfirmed.